Deshawn scripts a nightly code review that calls Claude Code unattended. He assumes the run would stop and ask before spending beyond his plan's allowance, as his terminal sessions sometimes do.

It won't. Depending on the plan and seat tier, Claude Fable models can bill to usage credits instead of the plan's included limits, and interactive sessions can show a consent prompt about that. In non-interactive mode with the `-p` flag, Claude Code never asks for consent. The same is true in an Agent SDK application that doesn't show the prompt. When a Fable request in either setting would bill to usage credits, Claude Code bills it without asking.

Before pointing the script at Fable, Deshawn can open `/model` in an interactive session and look for "Requires usage credits" on the Fable row. He can also launch the script on another model with `--model opus`.